**Is moving prompt blocks around a safe refactor?**

*I'm restructuring a Claude API prompt for caching: today's date and the user's question currently sit above the style guide and examples. Same words, new order, so I can skip testing, yes?*

The new order is right, but skipping the test isn't. Prompt caching reuses a prefix, meaning the opening part of the prompt, so static content goes first and whatever varies follows it. In your case the style guide and examples lead, and the date and question come after them.

Reordering still changes the prompt that the model reads, even when every word survives the move. Run your eval (the set of test tasks that you score outputs against) on the reordered version, and confirm that quality holds before you ship it.